**Q: Rolled `system_message_supported` back to `false` on self-hosted Claude Managed Agents and restarted. Why are some sessions still broken?**

The rollback doesn't repair sessions that already received a `system.message` event. The field in a model's `models.settings` entry decides whether sessions on that model accept those events. If it was `true` and your inference provider refuses a message with the `system` role on that model, every later turn of a session that received the event fails. Those failures continue after you set the field to `false`.

So the broken sessions are the ones that got the event while the field was on. Before you enable it again, for this model or another, confirm that the provider accepts a `system`-role message on that specific model.